**Q: Exact command for a DoD Outlook manifest for the Claude add-in? And does GCC High differ?**

With the claude-for-msft-365-install plugin, a US Gov DoD Outlook manifest is built like this, where `<provider keys>` are the keys for your cloud and `<your-app-guid>` is your own Entra app:

```bash
node "${CLAUDE_PLUGIN_ROOT}/scripts/build-manifest.mjs" outlook manifest-outlook.xml \
  <provider keys> entra_sso=1 graph_client_id=<your-app-guid> graph_cloud=us-gov-dod
```

GCC High differs in one respect: the same command works without `graph_cloud`, because the add-in detects that cloud on its own.

```bash
node "${CLAUDE_PLUGIN_ROOT}/scripts/build-manifest.mjs" outlook manifest-outlook.xml \
  <provider keys> entra_sso=1 graph_client_id=<your-app-guid>
```

DoD tenants need the extra key because auto-detection would select GCC High for them.